**Plan persistence with Claude Agent SDK plan mode**

Plan persistence means capturing the plan that a Claude Agent SDK agent writes in plan mode and saving it to a persistent markdown file. Plan mode, set with `permission_mode="plan"`, produces a detailed execution plan without performing actions. Because such plans are valuable artifacts for review and decision-making, a saved file lets stakeholders read one before they approve execution. The Claude Cookbook's chief of staff agent demonstrates the technique with Python helper functions.